**Titan Email: what the plugin connects to Claude**

Titan Email is a plugin listed in the Claude marketplace. It works through an integration called Titan MCP, which links Claude to a user's Titan business email account. Once that link exists, four parts of the account become accessible to Claude: email, calendar, tasks and contacts.

The marketplace listing describes five kinds of work that Titan MCP makes possible. Claude can search and read mail, reply and send on the user's behalf, check availability and book meetings, manage a to-do list, and organize the inbox with labels. The listing attaches a condition to all of this: availability depends on the user's Titan plan, and that plan varies by provider. It points readers to the documentation for details.

On the reading side, the listing is specific about what Claude can see. For email, reading covers searching, opening messages and threads, and browsing folders and labels. Beyond email, Claude can read the user's calendar availability, tasks and contacts. The calendar item is worded as availability, which matches the listing's description of checking availability before booking meetings.

Access to the account is handled with OAuth 2.0. According to the Titan Email listing, Claude never receives the user's Titan password. The listing's own summary of the plugin reads: "Your email, calendar, tasks, and contacts — all accessible to Claude through Titan's secure MCP integration." The word "secure" there is the listing's description of the integration.